**Running commands and background processes under a pause**

Running commands usually end at once when an agent on a self-hosted Claude Managed Agents server is paused, provided the sandbox uses the release's sandbox images, or within about 30 seconds if the worker still responds. Other workers can finish them instead. Background processes aren't bounded that way: they run until the session's container or pod ends. Where a worker runs outside a container or pod, they can keep running after the worker itself ends. Stop the sandbox in either case.